**Q: I thought Claude Code was terminal-only. I've been fighting install errors for an hour and honestly hate the command line. Any other way in?**

Yes, you can skip the terminal. The Claude Code Desktop app lets you install and use Claude Code through a graphical interface.

How you get it depends on your operating system. On macOS or Windows, you download the app for your platform and start coding without any command-line setup. Linux is the exception: there you install the Claude Code Desktop app with apt, the package manager, by following the Linux install instructions.